**The `scope` field on `org_data_export_started` and `org_data_export_accessed`**

`scope` is an optional field that gives the breadth of an organization data export. It appears on the `org_data_export_started` and `org_data_export_accessed` activities that the Compliance API returns from `GET /v1/compliance/activities`. The value is `member_own_data` when the export holds only the requesting member's own data. On every other export the field is absent, and it is also absent on records written before it was introduced.

```json
{ "type": "org_data_export_started", "scope": "member_own_data" }
```